The founder of a small app company plans to stay silent while the team gathers a user's data, then send one complete reply just before time runs out.

Step 5 of the dsar-response skill, in the privacy-legal plugin of Anthropic's claude-for-legal repository, steers away from that plan. For a Data Subject Access Request (DSAR) it has Claude draft two separate letters, because most regimes expect or require a prompt acknowledgment apart from the substantive response. The skill says to produce both and not to collapse them into one letter that waits until the 45-day deadline. The acknowledgment (Step 5a) targets same-day to 3–5 days after receipt and contains no substantive disclosure. The substantive letter (Step 5b) carries the disclosure, deletion confirmation or portability export and goes out by the statutory deadline, or the internal SLA if tighter. Both are drafts for attorney review.